A tool class in the Anthropic Java SDK defines a Claude tool: its public fields are the parameters, and a method of its own, such as `execute()`, can hold the logic. `@JsonClassDescription` describes the tool and `@JsonPropertyDescription` describes each parameter. The class must be top-level or a `static` nested class.

```java
import com.fasterxml.jackson.annotation.JsonClassDescription;
import com.fasterxml.jackson.annotation.JsonPropertyDescription;

enum Unit {
    CELSIUS,
    FAHRENHEIT
}

@JsonClassDescription("Get the weather in a given location")
static class GetWeather {

    @JsonPropertyDescription("The city and state, e.g. San Francisco, CA")
    public String location;

    @JsonPropertyDescription("The unit of temperature")
    public Unit unit;
}
```